Fifteen tools are listed on the Claude marketplace for working with a firm's Addepar data in Claude. Four are named as searches: `search_addepar_product_docs`, `search_entities`, `search_portfolio_query_attributes` and `search_transaction_query_attributes`. The other eleven are `get_all_entities`, `get_current_user`, `get_exposure`, `get_ownership_graph`, `get_performance_attribution`, `get_portfolio_attribute_metadata`, `get_portfolio_data`, `get_private_fund_cash_movements`, `get_transaction_attribute_metadata`, `get_transactions` and `get_upcoming_private_fund_capital_activity`. Together they make up the tool set of Addepar MCP, Addepar's connector for investment professionals.